**Q: Test permissions won't even run for the Microsoft 365 connector in Claude because our tenant hasn't approved it. What now? Do I need separate links for the two apps?**

You don't need separate links. When the permission check (available on Team and Enterprise plans) can't run because your Microsoft Entra tenant hasn't approved the connector, you have two options. Select **Approve in Microsoft Entra**, or select **Copy link** and pass the link to your Microsoft administrator. That link covers both apps the connector uses in your tenant, **M365 MCP Client for Claude** and **M365 MCP Server for Claude**. The person who approves the connector for a tenant is a Global Administrator.